**A long-running thread in my Claude Code project says "Claude ran out of context on this turn". Do I always have to restart it by hand?**

Not always; read the rest of the message first. In Claude Code Projects (public beta), this error means the thread filled its context window. If the message says the thread continues in a fresh session, it carries on by itself and you have nothing to do. If the message doesn't say that, go to the project conversation and ask Claude to start a new thread for the remaining work.